**The compaction prompt in long agentic search runs**

The compaction prompt is the instruction used when server-side compaction in the Messages API condenses a long conversation. In the Claude Cookbook's Python agentic search harness, this prompt restates the original question. The loop drops pre-compaction history from its messages, and the restated question is what lets the agent survive compaction and keep working on the task. When compaction happens often, restating the question in the compaction prompt is the single biggest lever in the harness.